The Claude Console action named **Archive** retires an MCP tunnel, the Claude Platform feature that routes traffic to MCP servers running inside a private network. Its effect is immediate: from the moment it is applied, the tunnel accepts no connections. It is also permanent, so the tunnel cannot be brought back into service later. MCP tunnels on Claude Platform are in research preview, and access has to be requested.